A laptop, a workload hosted on Google Cloud and a machine holding a key file each authenticate differently to Claude Models on Google Cloud (Anthropic managed), the Anthropic-operated Claude API reached through a Google Cloud project. The laptop runs `gcloud auth application-default login`, the hosted workload uses its attached service account, and the key file is named in `GOOGLE_APPLICATION_CREDENTIALS`. Teams using service account impersonation or Google's Workload Identity Federation are also covered. In every case, the platform's beta SDK clients take their Google access token from Application Default Credentials.

```python
from anthropic import AnthropicGoogleCloud

# ANTHROPIC_GOOGLE_CLOUD_PROJECT and ANTHROPIC_GOOGLE_CLOUD_WORKSPACE_ID are set
client = AnthropicGoogleCloud()
```